# Reference card: terms used in the availability and data rules for system messages

**Mid-conversation system message.** In Claude's Messages API, a message whose `role` is `"system"`, appended to `messages` where the instruction becomes relevant. One that carries content cannot be the first entry. Instructions that apply from the start belong in the top-level `system` field.

**Applicable endpoint.** The endpoint that the feature's data handling terms cover. Only one is named: `/v1/messages`, when the request includes `role: "system"` messages.

**Request-shape capability.** The category that the feature falls under. It changes what a Messages API request may contain, and the message travels the standard inference path. After the response is returned, nothing is stored server-side.

**ZDR.** Zero data retention. The feature is eligible, and restrictions apply to Covered Models.

**Hosting option.** On Microsoft Foundry, whether the offering is hosted on Anthropic or hosted on Azure. The two have different model lists for this feature.

**Fable models.** Claude Fable 5.2, Claude Fable 5.1 and Claude Fable 5. All three accept mid-conversation system messages on Amazon Bedrock (bedrock-runtime), Claude Platform on AWS, Claude Models on Google Cloud (Google managed) and Microsoft Foundry (hosted on Anthropic). None appears for Foundry hosted on Azure.

**Claude Opus 5.6.** A model with the same pattern on those platforms: supported on the four just named and unlisted for Foundry hosted on Azure.

**InvokeModel and Converse.** Two ways of calling a model on bedrock-runtime. Mid-conversation system messages are available through InvokeModel only.